Participants in Code with Claude 2026 Workshop W5 take an outdoor-gear retailer's inventory-management agent, which works on simulated data, and break it apart with Skills, code execution and a single subagent. The workshop materials are called StockPilot and are marked as unmaintained and closed to contributions. One of their skills covers the weekly inventory report: it is named weekly-report and sits in the anthropics/cwc-workshops repository on GitHub under the path `agent-decomposition/.claude/skills/weekly-report/SKILL.md`.